**Session status while a dynamic workflow runs (Claude Managed Agents, beta)**

In Claude Managed Agents (beta header `managed-agents-2026-04-01`), an agent with dynamic workflows can start a workflow run to handle work with many pieces, such as hundreds of documents. The run spreads that work over threads, each a context-isolated event stream, inside one session. Runs change what the session's status means.

A run that is running holds the session at `running`, including moments when none of its threads is working. During that time only one kind of `session.status_idle` can arrive: one with `requires_action`, sent when no thread is working and one is waiting on the client. It follows that a single waiting tool call doesn't produce an idle while sibling threads are busy. A client therefore responds to `agent.tool_use`, `agent.mcp_tool_use` and `agent.custom_tool_use` events when they arrive and doesn't hold its answers until a `requires_action` idle.

An idle run has no such hold on the session. Once every open run is idle, the session can report `idle`, either at the budget (`budget_reached`) or after an interrupt. An `idle` session can thus still have runs open.

The end of a run doesn't normally bring the session to rest straight away. The agent gets an ending notice and takes a turn on it, and the session usually stays `running` through that turn. The sequence has exceptions: an idle with `requires_action` or `retries_exhausted` can come first, and an interrupt or the budget can hold the notice, so the agent's turn doesn't follow at once.